**`event_types: list` in the Python sync loop**

`event_types` is annotated as a plain `list` because the Python SDK has no type for `session.files_synced`, the preview event that a self-hosted Claude Managed Agents server sends after copying a turn's outputs. The loop below passes that list as `types` and gives up after 60 tries, as the event never comes when a turn changed no outputs.

```python
client = Anthropic()
session_id = os.environ["SESSION_ID"]
betas = ["managed-agents-2026-04-01", "self-hosted-files-2026-12-09"]
event_types: list = ["user.tool_result", "session.files_synced"]

for _ in range(60):
    events = client.beta.sessions.events.list(
        session_id, types=event_types, order="desc", limit=1, betas=betas
    )
    if events.data and events.data[0].type == "session.files_synced":
        break
    time.sleep(5)
```